# How RedisSessionStore lays out and keeps transcript data

`RedisSessionStore` is the reference Redis implementation of the `SessionStore` protocol in the Claude Agent SDK for Python. A session store receives a mirror of each session's transcript. This one is example code meant to be copied, and it is not maintained as production code.

The adapter spreads its data over four kinds of key, all starting with the `prefix` given to its constructor:

```
{prefix}:{project_key}:{session_id}             list
{prefix}:{project_key}:{session_id}:{subpath}   list
{prefix}:{project_key}:{session_id}:__subkeys   set
{prefix}:{project_key}:__sessions               zset
```

The first list holds the main transcript, one JSON entry per element. Subagent transcripts go into lists of the second form, one for each subpath. The `__subkeys` set records which subpaths exist under a session. The `__sessions` zset (a sorted set) maps each `session_id` to its mtime in milliseconds.

Writing and reading are short operations. A call to `append()` performs an `RPUSH` and updates the index, both within a single `MULTI`. A call to `load()` runs `LRANGE 0 -1`.

Nothing in this layout expires automatically. The adapter never expires keys, so removing old transcripts takes either Redis key expiration or a scheduled sweep over the prefix. A `delete()` method exists and cascades to the subpath lists and index entries, but it runs only when the application invokes the SDK's `delete_session_via_store()`.

Transcripts on local disk follow a separate rule. Those under `CLAUDE_CONFIG_DIR` are swept by the CLI according to its `cleanupPeriodDays` setting, independently of the Redis data.